Andy Fang of DoorDash said that setting time constraints, such as his challenge to finish projects in 3 to 5x less time using AI, is "pretty eye opening" about the types of challenges people run into. The co-founder told Boris Cherny on Office Hours that a lot of those challenges concern two things. One is how people use coding agents. The other is how they use standardized skills so that everyone can get the learnings of the most prolific people.